**Q: I'm new to the Anthropic Rust SDK. Where do I find the organization-level calls for things like plugins and connectors?**

They sit in the beta part of the client, under `client.beta().organization()`. That accessor leads to the methods for organization plugins, plugin marketplaces, academy enrollments, connectors, connector requests, connector request blocks and telemetry destinations, and those methods call `/v1/organizations/...` endpoints.

Every method takes its own params struct, such as `ConnectorListParams` for listing connectors. Awaiting the call returns that method's result type, and each `list` method in this group returns `Page<T>`, where `T` is the item type.

```rust
// params: ConnectorListParams
// GET /v1/organizations/connectors, returns Page<BetaConnector>
client.beta().organization().connectors().list(params).await
```